Stagehands at a touring theatre company trade jokes, call times and photos in one Slack channel, and the production manager wants Claude to stay out of it unless somebody asks by name. The Claude Tag API (in beta, for Claude Enterprise organizations only) covers this with the reply mode, the setting for how Claude takes part in a channel. The company's developer sends Update Slack Channel this body:

```json
{"settings": {"reply_mode": {"type": "mention_only"}}}
```

The value is an object, and a bare string returns `400`. In claude.ai the option reads **Only when @-mentioned**.

The manager should expect two exceptions. Claude can keep replying without a mention in a thread that it's already part of. In a code channel, meaning one started from another channel, it also answers a person's messages with no mention.